**`Link` element in a Claude Code mod**

`Link` is the element with which a Claude Code mod puts a URL in its interface. It takes the address in `href` and the wording in `label`, and draws the label followed by the URL. In JavaScript:

```javascript
Link({ href: 'https://code.claude.com/docs', label: 'Claude Code docs' })
```

In the terminal, the URL is drawn as text after the label, so this call produces one line: `Claude Code docs`, then the address in gray. Whether clicking opens the address depends on the terminal that the user runs.